**Q: Setting up Claude in Microsoft Foundry and I see "Hosted on Azure" versus "Hosted on Anthropic". Does the first one mean Microsoft runs the model?**

No. Anthropic operates the service under both hosting options. What changes is the infrastructure on which inference runs. With "Hosted on Azure", the Anthropic-operated service runs on Azure infrastructure. With "Hosted on Anthropic", the Anthropic-operated service runs on Anthropic's own infrastructure. You pick between them when you configure the deployment, which is the model instance that you call through the API. So the label tells you whose infrastructure does the computing, while the operator stays the same. The two options also differ in which models and deployment types they offer, so check those before choosing.